To get cache diagnostics on a Claude API Messages request, add the `diagnostics` object to the request. No beta header is needed for this: the feature has been out of beta on the Claude API since September 23, 2026. An integration built during the beta may still send a header named `cache-diagnosis-2026-04-07`. That header has become optional, and requests that carry it keep their earlier behavior.